`openTelemetry: { conversationId }` is a request option in the Anthropic TypeScript SDK that attaches an OpenTelemetry conversation ID to one call. Request options are the second argument of a method such as `client.messages.create`. The first argument, the request body with `model`, `max_tokens` and `messages`, is not where the ID goes.

```typescript
const message = await client.messages.create(
  { model: "claude-opus-5-6", max_tokens: 1024, messages: [{ role: "user", content: "Hello, Claude" }] },
  { openTelemetry: { conversationId: "conv_42" } },
);
```